The team behind a customer-email tone checker on the Claude API keeps arguing over individual test results. One person thinks an email marked "rude" was merely brief. Nobody has time to reread the expected answers with fresh eyes.

A recurring eval practice fits here: periodically have a strong model review the eval itself. Give it three things to read: the cases, the rubric (the criteria used for grading) and a few graded transcripts. Then ask it where a reasonable person would disagree with the label, which is the answer or grade recorded as correct.

The question targets the kind of dispute this team has, where a label is debatable. The practice is worth suggesting regardless of what an eval audit finds, and it is meant to be repeated. The team schedules the review and takes each flagged label to its next meeting.